**Q: Which attributes can I read but not set on `anthropic_beta_claude_tag_slack_workspace`? I'm assuming `created_at` stays fixed for a given workspace ID.**

Your assumption holds. In the Anthropic Terraform provider, `created_at` is a String giving the time the workspace was set up, by whichever route, and it does not change for as long as `id` does not.

The resource has four read-only attributes in total: `created_at`, `slack`, `sources` and `updated_at`. `slack` holds Slack's own identifier for the workspace, separate from the `slws_` value in `id`. `sources` gives, for each setting, the settings level that its value in `settings` comes from. `updated_at` is the time Claude Tag's record of the workspace last changed.